A bug ticket at a commercial print shop reads: "Catalog is wrong twice. It's missing the Anthropic-made add-on I use daily, and it shows one called 'quote helper' that engineering never shipped."

The catalog is built on `GET /v1/organizations/plugins`, the listing endpoint of the Plugins API for Claude Enterprise organizations, and both results are expected behavior.

Plugins that Anthropic publishes are not inventoried, so they don't appear in this list. If the shop wants to see them on a dashboard, their usage is reported by the Analytics APIs.

The unfamiliar entry has a simple explanation too. Members and administrators can add plugins directly in claude.ai, which means that the inventory might list plugins that none of the shop's pipelines created. The developer closes the ticket and changes the catalog so that it no longer treats an entry missing from the release history as an error.